A value of `0.2479` on a Schwab position says that the position makes up 24.79% of the securities the account holds long. It does not describe a share of the account's total value. The Claude for Financial Advisors plugin has Claude leave such a fraction unconverted and show it next to the market value of the position and the long securities market value of the account. The figure, which runs from 0 to 1, is Schwab's "percent of account".